A business's definitions, targets and notes can disagree with one another in scope, approval, version or effective dates. Auditing them for such conflicts and producing a draft plan to resolve them is handled by one of the 12 skills in the Business Context Skills - Automations.app plugin on the Claude marketplace, listed there as business-context-conflict-freshness.